**A study order for a developer new to thinking on the Claude API**

Thinking is the reasoning that Claude does on the way to an answer, and a thinking block is the unit in which an application handles that reasoning. A developer who plans to ship a tool-using agent can learn the subject in four stages, each built on material that Anthropic publishes.

**Stage 1: thinking alone.** Start with the cookbook recipe "Work with thinking blocks". It covers using adaptive thinking, reading and streaming Claude's reasoning, and counting the tokens that the reasoning takes.

**Stage 2: one tool call, read closely.** A tool loop is the exchange in which Claude asks for a tool and the application runs it and reports back. The example "Reading the requests of a Messages API tool loop" takes a single tool call and goes through the two requests and their responses, one field at a time.

**Stage 3: the two features together.** Adaptive thinking can be combined with tool use. The cookbook recipe "Use thinking with tools" shows the combination with one tool call and with several.

**Stage 4: a complete agent.** The example "Build an agent that thinks across tool calls" produces a small inventory agent. Two behaviors define it. The agent reasons between its tool calls, and it carries that reasoning from one turn into the next.

A developer who already knows the tool loop can skip stage 2 and go from the first recipe to the second.